An indie game developer reuses one in-process MCP server across several TypeScript Agent SDK scripts. In the nightly script, which runs in `bypassPermissions` mode, Claude must never call `wipe_leaderboard`. Her workaround is a line in the prompt asking Claude to avoid it.

A tool policy with `permission_policy: "always_deny"` blocks Claude's calls to the tool. Claude Code removes the tool from Claude's context in every permission mode, including `bypassPermissions`. She spreads the config returned by `createSdkMcpServer()` and adds the entry:

```typescript
mcpServers: {
  game: {
    ...game,
    tools: [{ name: "wipe_leaderboard", permission_policy: "always_deny" as const }]
  }
}
```

Removal requires Claude Code v2.1.324 or later, while the policy list itself needs Agent SDK v0.3.301 and Claude Code v2.1.301 or later. A mod's own call to the tool can still run without her approval.